**How workload authorization grants work in self-hosted Claude Managed Agents**

Many MCP servers sit behind an OAuth authorization server and accept only access tokens that it issues. Workload authorization grants (WAG) give self-hosted Claude Managed Agents a way to call such servers. They belong to the agent identity feature and are in beta. Instead of you supplying a token, your own server obtains an OAuth access token for each agent.

The exchange has two moves. Your server first signs a grant, which is a short-lived JSON Web Token (JWT). The grant names the agent, not a human user. Your server then presents the grant to the authorization server that protects the MCP server and receives an access token in return.

Two consequences for trust follow from this design. Because the grant is a signed statement of agent identity, anyone in possession of the signing key is able to sign as any agent. Should the key leak, it stays usable until every authorization server has dropped it. And because the access belongs to the agent, every person who can start one of that agent's sessions, or send a message to one, is using that access.

Self-hosted Claude Managed Agents is available on request: an organization asks for access through its Anthropic account team. Members of a Claude Console organization that already has access sign in to the Console and switch to that organization.